**The single-`tool_result` limit behind left-out-response handling**

Async tools on the Claude Messages API let an application answer a slow call with `status: "running"` and deliver the outcome afterward. One limit shapes how such results are sent: each `user` message holds at most one `tool_result` per call. The limit matters when a new result must join a message that was already sent, which happens after the application leaves a Claude response out of `messages`. The application first checks what that message has for the call. It can have nothing, the call's first running result, or a progress update (a later running result), and each case is handled differently.